# Reading an inherited Rust project that calls Claude

An unfamiliar codebase built on the Anthropic Rust SDK (beta) reveals a lot through a few searches.

**Search for `anthropic::platforms`.** Any hit means the project uses a cloud platform client. The SDK has a distinct client for every platform, and the matching Cargo feature (an optional part of the crate) has to be on. For the Amazon and Microsoft platforms, the module tells you the target:

| Module found | Platform | Feature to expect |
| --- | --- | --- |
| `bedrock` | Amazon Bedrock (`bedrock-runtime`) | `bedrock` |
| `bedrock_mantle` | Amazon Bedrock (`bedrock-mantle`) | `bedrock` |
| `aws` | Claude Platform on AWS | `aws` |
| `foundry` | Microsoft Foundry | `foundry` |

The feature list alone can't tell the two Bedrock clients apart, since `bedrock` enables both. Check the import. Also keep `aws` separate in your mind from Bedrock: it is its own feature and its own module.

**Search for `.post(` and `.get(` on the client.** A line such as the following calls an endpoint by path, which is the approach for endpoints that the SDK has no method for (`/v1/widgets` is a placeholder):

```rust
let body = json!({ "name": "my-widget" });
let widget: Value = client.post("/v1/widgets").json_body(&body).await?;
```

Here `json_body()` supplies the request's JSON body.

**Search for `from_file_id`.** This marks a place where an uploaded file enters a message. Trace backward and you should find the upload that produced the ID:

```rust
let upload = Upload::from_bytes("Crabs walk sideways.", "notes.txt").content_type("text/plain");
let file = client.files().upload(upload).await?;
let document = DocumentBlockParam::from_file_id(&file.id);
```

The `Upload` value describes the file, `files().upload()` sends it, and the document block refers to it by `file.id`.